A null seat tier in an SSO mapping record from the Claude Compliance API means that the mapping assigns no seat to the members of that identity provider group. Otherwise the value is the tier those members are assigned. That value sits in the optional `seat_tier` field, next to `idp_group_name`, which names the group. Both belong to the objects in `current_mappings`, the post-change list on the `org_sso_seat_tier_mappings_updated` activity that `GET /v1/compliance/activities` returns.